**Q: Claude ran a checkout in Claude Code and Git printed `unable to unlink old`. I assume the checkout was aborted and nothing changed?**

Don't assume that. The message means that Bash sandboxing, which limits where Claude's shell commands can write, blocked Git from replacing a file during a merge or checkout, such as a file at a protected path. Git can print the message, switch branches anyway, and leave the blocked file unchanged.

To recover, open a terminal outside Claude Code and inspect the repository:

```bash
git status
git stash list
```

The first command shows partially updated files, and the second shows stashed changes. After checking both, finish the merge or checkout in that same terminal.